A software engineer who recently left a consumer app startup for a drug developer proposes making the company's first AI project a system that helps scientists with their hardest decisions. Her colleagues wonder whether that is the right place to begin. Anthropic's "Enterprise AI Transformation Guide for Life Sciences" argues for a different order. Unlike industries where "move fast and break things" is acceptable, the guide says, life sciences demands a measured approach. Its advice is to start with lower-risk, high-value applications, because these build capability and trust. More complex scientific decision support comes after that. On this reasoning her idea would wait until simpler projects, such as scientific documentation or literature review, have built that capability and trust.